**Q: A teammate told me to run /compact in Claude Code before I step away for a long stretch, not once I'm back. Is that actually cheaper?**

Yes, your teammate is right. `/compact` replaces the conversation with a shorter summary of it. Afterwards nothing in the conversation matches the prompt cache (the server's saved state for the start of a request it just saw), although the system prompt in front of the conversation survives. Writing the summary is cheap as long as the old conversation is still in that cache, and the cache expires with time. Lydia Hallie's article "Maximizing the value of your Claude Code sessions" therefore says compacting is a lot cheaper before a long break than after one.